# Questions from users about Claude Desktop v20.10192.0

These answers describe the release of 2026-12-29. Items marked 3P concern third-party deployments.

**Can I rely on a pasted lab value now?**
Check it. Pasting from Word, Excel, PowerPoint, and web pages improved, and symbols such as μ survived in many more cases. A paste could still change 25 μg into 25 mg, so read over units and doses.

**My task crashed after Claude posted a message. What happens on Try again?**
For tasks on your computer, the release told Claude not to redo work that was already finished, and a posted message counts as such work. In addition, when a command in a task ran out of time, Claude could see the output printed before the cutoff.

**Is "Select all" safe after a search in Recents? (3P)**
It picked up fewer chats that only nearly matched, but not zero. Searches such as "§ 6" or "5 %" could still include near matches. Look through the list before deleting.

**Does Claude know my time zone? (3P)**
If your administrator set `locationMetadataEnabled` to `false`, Claude wasn't told it. Otherwise you could turn this off yourself in Settings > Privacy. In sessions on your computer, Claude could still read the clock.

**Why did Claude's reply pause after it suggested a plugin? (3P)**
It was waiting, for up to ten minutes, for Add or Not now. After Add, the reply could use that plugin's skills. Claude also began offering to make a skill from steps you repeat often, unless `skillCreationEnabled` was `false`.